**Who owns MCP Server Cards?**

*I've got feedback on the Server Card format and how cards get discovered. Since it's all about finding MCP servers, I take it to the Registry Working Group, yes?*

Take it to the Server Card Working Group instead. In the Model Context Protocol (MCP) project, that group owns both the Server Card format and its discovery mechanism. The Registry Working Group lists them as out of its scope and only coordinates on alignment with `server.json`, the registry's format for describing a server. The two are closely linked, which explains the confusion. According to the Registry charter, the registry will expose Server Cards along with local package-related metadata for published entries, and `server.json` and Server Card must stay aligned.